A customer-managed encryption key (CMEK) for Anthropic's Claude products resides in one of three key management services: AWS KMS, Google Cloud KMS, or Azure Key Vault. From there it wraps and unwraps the data keys that encrypt your stored data, without leaving the service. Budget for the possibility of a fee, since the cloud provider hosting the key might charge for it.